**Can EFS be passed along to our end customers, or is it just for us?**

By default it's just for you. Enterprise Frontier Safeguards (EFS) is limited to your organization's internal use unless Anthropic approves your company to offer EFS to your customers. Until you have that approval, don't extend it to them. An approval that you get by applying from a software vendor's link covers internal use only.

Keep in mind as well that EFS is in beta. Anthropic makes it available under the agreement it has with you, for example the Internal use only terms, the Commercial Terms of Service, and the Service Specific Terms.